**How tres-erp-rule-suggestions is triggered**

The `tres-erp-rule-suggestions` skill, part of the TRES Finance plugin for Claude Code, is marked as user-invocable in its front matter:

```yaml
name: tres-erp-rule-suggestions
user_invocable: true
```

Its description gives the trigger as a user asking to create, review, or fix ERP rules or accounting mappings for an organization. All three kinds of request fall within its scope, so it covers work on existing rules as well as new ones.